`default_config.permission_policy` on an `agent_toolset_20260401` entry applies one permission policy to every tool in the Claude Managed Agents (beta) agent toolset. Java and PHP write it `defaultConfig.permissionPolicy`; C# and Go write `DefaultConfig.PermissionPolicy`. This Python SDK example makes each agent toolset call wait for approval:

```python
agent = client.beta.agents.create(
    name="Coding Assistant",
    model="claude-opus-5-6",
    tools=[
        {
            "type": "agent_toolset_20260401",
            "default_config": {
                "permission_policy": {"type": "always_ask"},
            },
        },
    ],
)
```